Two engineers building a recipe assistant on Amazon Bedrock disagree about routing. One wants requests to go wherever they are most likely to be served during the dinner rush. The other wants a test in which traffic follows a known geographic path. Bedrock has an endpoint type for each goal, starting with Claude Sonnet 4.5, Claude Haiku 4.5 and Claude Opus 4.5. Global endpoints route dynamically for maximum availability, which matches the dinner-rush goal. Regional endpoints guarantee that data is routed through specific geographic regions, which matches the fixed-path test. The choice affects cost, because a regional endpoint carries a 10 percent premium over a global one. Implementation details for global versus regional endpoints depend on whether the application calls `bedrock-mantle` or `bedrock-runtime`, so the team should first confirm which of the two it uses.